While a restaurant's purchasing agent was collecting supplier quotes, one of Claude's responses came back empty and the code discarded it. A moment later the seafood quote arrived. Should it start a fresh message?

No. The quotes are async tool calls on the Claude API, whose results come in over time. When a response is left out of `messages`, because it was empty or because `max_tokens` cut it off in the middle of a tool call, the `user` message sent last is still the end of the list. The new result belongs in that same message.

One limit governs the edit: a message can contain only one result per call. If it has nothing yet for the seafood call, the code simply adds the result, running or final. If it already has one, the new result can't be added as a second block.